**How an MCP client and server learn which extensions the other supports**

Optional additions to the Model Context Protocol (MCP) are disabled by default and need a developer's explicit opt-in, so two peers need a way to tell each other what is enabled. They negotiate by advertisement: the client lists its supported extensions in its capabilities, and the server lists its own in the server capabilities. Each entry is keyed by a unique identifier such as `io.modelcontextprotocol/ui`. The field holding these entries on both sides is named `extensions`:

```json
"extensions": {
  "io.modelcontextprotocol/ui": {
    "mimeTypes": ["text/html;profile=mcp-app"]
  }
}
```